The Northwind Marketplace listing policy, a sample in the content moderation recipe of Anthropic's claude-cookbooks repository, is written in plain English as numbered clauses under four headings: prohibited claims, off-platform activity, counterfeit risk, and regional and seller rules. Its example clauses turn on the listing text, the price, the product category, the seller's status and the region. Outcomes include outright rejection, as for a listing that asks buyers to pay outside the marketplace, and flagging for review, as for a new seller's electronics listing priced above $500.